Whenever a task begins, a TypeScript Agent SDK app gets a `type: "system"`, `subtype: "task_started"` message. A Bash command or Monitor watch shows `task_type: "local_bash"`, a subagent shows `"local_agent"`, a background MCP tool call shows `"mcp_task"`, and `"remote_agent"` is another possible value. Besides `task_id`, `description`, `uuid` and `session_id`, the message can include `run_id`, `tool_use_id`, `subagent_type`, `task_type`, `is_backgrounded`, `spawn_depth`, `parent_task_id`, `workflow_name`, `prompt` and `ambient`. Its type is `SDKTaskStartedMessage`.

```typescript
if (message.type === "system" && message.subtype === "task_started") {
  console.log(message.task_id, message.task_type, message.description);
}
```